**Q: MCP servers in the TypeScript Agent SDK: can I manage them after `query()` has been called, or is the `mcpServers` option my only handle?**

The `Query` object that `query()` returns has six methods for MCP (Model Context Protocol) servers:

```typescript
mcpServerStatus(): Promise<McpServerStatus[]>;
reconnectMcpServer(serverName: string): Promise<void>;
toggleMcpServer(serverName: string, enabled: boolean): Promise<void>;
setMcpServers(servers: Record<string, McpServerConfig>): Promise<McpSetServersResult>;
readMcpResource(serverName: string, uri: string): Promise<SDKControlMcpReadResourceResponse>;
setMcpPermissionModeOverride(
  serverName: string,
  mode: 'default' | 'auto' | null
): Promise<{ warning?: string }>;
```

`mcpServerStatus()` takes no arguments and resolves to an array of statuses. `reconnectMcpServer()` and `toggleMcpServer()` target a server by name, and `readMcpResource()` adds a resource URI. For `setMcpPermissionModeOverride()`, `mode` accepts only `'default'`, `'auto'` or `null`, and the resolved object can carry an optional `warning` string that your code can check.